A freelance developer, Tomás, has connected six repositories for remote Claude Code: a storefront, a billing service, and four side projects. Today he only wants a bug fixed in the storefront. His habit has been to disconnect the other five first, on the assumption that Claude can browse everything he has linked.

That step isn't needed to limit access. In remote Claude Code, Claude reaches only the repository in which the Claude Code session was started. Connecting a repository is not the same as opening it to Claude: a repository that Tomás has connected, but has not started a session in, is not accessed.

So he starts his session in the storefront repository. Claude works there, and the billing service and side projects stay untouched, since he has begun no session in them.